# Side by side: streamed thinking under `"summarized"` and `"omitted"`

When Claude thinks before answering, a streamed Messages API response includes `thinking` content blocks. The thinking `display` value decides what those blocks show. The table compares the two values.

| Question | `display: "summarized"` | `display: "omitted"` |
| --- | --- | --- |
| Do `thinking_delta` events arrive? | Yes | Yes, one or more for each block |
| What is in the `thinking` string? | A summary of the thinking | Nothing, in every event |
| Which delta comes last in the block? | `signature_delta` | `signature_delta` |
| Must the `signature` be kept with the block? | Yes | Yes |

A summary reaches the client in this shape:

```json
{
  "type": "content_block_delta",
  "index": 0,
  "delta": {
    "type": "thinking_delta",
    "thinking": "Let me solve this step by step..."
  }
}
```

The last two rows matter for anyone who picks `"omitted"` and assumes the block can be ignored. Although no words appear, the block still closes with a `signature_delta`, and the client stores its `signature` together with the block.

**Timing on two models.** Claude Opus 5.6 and Claude Sonnet 5.6 don't stream summaries while thinking is under way. If a block gets a summary, that summary arrives after the block's thinking has ended, and a block might get none. An application that selects `"summarized"` on these models in order to show live commentary will have no text to show during the thinking itself.

This delay affects timeouts. Until the summary arrives from Claude Opus 5.6 or Claude Sonnet 5.6, a client should treat each empty `thinking_delta` event as a sign of progress, so that it doesn't time out on a stream that is still active.